**Questions from a sales team adopting Claude**

*In what order should we connect our tools?*
Start with calendar and email, then add the CRM. Each connection is a connector, which lets Claude search that app and act in it.

*We use Outlook. Which connector do we need?*
Connect Microsoft 365. It handles both email and calendar.

*Do we have to write our own instructions for common sales jobs?*
The Sales plugin for Claude comes with ready-made skills (saved instructions, one task each) for call prep, call summaries, pipeline reviews and forecasts.

*Our process differs from the defaults. Can the plugin adapt?*
Yes. You can customize the Sales plugin so that its skills follow your team's process.

*Which skill gets me ready for a meeting?*
Use `/call-prep`. Its brief lists the attendees, account history, prior call context drawn from transcripts, open opportunity status and suggested discovery questions.

*Which one handles the work after a call?*
Use `/call-summary`. It takes either a call transcript or your notes and returns a follow-up email draft for the customer, an internal chat summary and proposed CRM updates.

*How do I tell the two apart quickly?*
`/call-prep` looks ahead to an upcoming meeting and gives you one brief. `/call-summary` works from a call that has already happened and gives you three outputs, for the customer, your team and the CRM. Both become available in any chat once the plugin has been added.